**A Note to a New Teammate on Our Claude Judge Call**

You asked what the second Claude call in our eval does. It is the judge: it grades what the product wrote. Ours is pointwise, meaning it reads the case input, one output and the rubric, and replies with a score and a brief explanation. We use it because our release-note summaries are open-ended, with clear quality criteria but no single right answer.

There are three models to choose among. `claude-haiku-5-5` is cheap and fast enough for every pull request. `claude-sonnet-5-6` sits in the balanced middle. `claude-opus-5-6` earns its cost when the criteria are nuanced enough that a weaker judge would miss the point. The same options hold if we move to a pairwise judge that compares two outputs. One rule overrides the rest: avoid judging with the exact model under test. Our product runs on `claude-sonnet-5-6`, so we pick between the other two.

Please don't replace the reply format with a prompt line like "respond with only JSON". The explanation field tends to contain quotation marks, and unescaped quotes break free-text JSON often enough to matter. We use structured outputs, passing this JSON schema through `output_config.format`:

```json
{
  "type": "object",
  "properties": {
    "score": {"type": "number"},
    "explanation": {"type": "string"}
  },
  "required": ["score", "explanation"]
}
```

The schema makes parsing deterministic when the response's `stop_reason` is `end_turn`, so check that field before trusting the parse.